**Why Claude Code in Claude Desktop resets its effort level**

A user who changes the effort level from the picker in a Claude Code session in Claude Desktop may find the next session back at an administrator's choice. That happens when a Team or Enterprise administrator manages the default, which is reapplied each time a session starts. It can be low, medium, high, xhigh or max, and Cowork sessions are unaffected. The string policy key responsible is `effortLevel`, null by default and supported from Claude Desktop version 1.25927.0.